An engineer at a game studio, Ines, uses an agent to review level scripts. She has been gluing the same paragraph of standing guidance onto the front of every request: act as a reviewer, keep to the studio's style, stay brief. The requests have become long and repetitive.

That guidance belongs in the system prompt, which holds the agent's instructions. With the Claude Agent SDK she sets it through `system_prompt` on `ClaudeAgentOptions` in Python, or `systemPrompt` on `Options` in TypeScript. The options object goes to `query()` next to the `prompt`, so her instructions live in the options and the prompt carries only the script she wants reviewed.

Like every other field in the options object, this one is optional, and it sits alongside settings such as `model` and `cwd`.